The Claude Marketplace lets an organization spend some of its existing Anthropic commitment on solutions sold by Anthropic's customers. Anthropic gives two aims for this arrangement: to simplify procurement and to consolidate AI spend. The wording is "some of" the commitment, so the Marketplace draws on a portion of what the organization has already committed to Anthropic. The solutions on offer are Claude-powered tools aimed at enterprise customers.